**`--max-time 600` in cloud Messages API requests**

`--max-time` is curl's timeout option, and it is set to `600` in every cloud example of the beta Create a Message endpoint (Messages API): Claude Platform on AWS, Google Cloud in both its Anthropic-managed and Google-managed forms, and Microsoft Foundry. All of those requests are non-streaming, with `"stream": false` in the body. The option is a curl argument placed before the body, not a header or a JSON field:

```bash
--max-time 600 \
```